A minimal launch in Claude Managed Agents takes four steps: create an agent (the reusable config), create an environment (where sessions run), create a session (one running instance of the agent), and then either send a user event or define an outcome. From there the agent provisions a sandbox, runs the loop, executes tools and streams events. When it is done, it emits `session.status_idle`.